The server chart, `kubernetes/server/chart`, is deployed first when an old self-hosted Claude Managed Agents release is redeployed on Kubernetes. The command runs from the old archive's top directory, and with autoscaling it does not start stopped servers:

```bash
helm upgrade cma-server kubernetes/server/chart --namespace cma-server -f cma-server-values.yaml --wait
```

The sandbox chart waits until that succeeds. Each environment then gets its own run, with its Helm release name, namespace and sandbox values file substituted:

```bash
helm upgrade cma kubernetes/chart --namespace cma -f cma-values.yaml --wait
```